An IT coordinator supports two research groups that use the same standalone science app from Anthropic. One group is on a Team plan and the other on an Enterprise plan, and he needs to tell each how long the app will keep working.

The app is Claude Science, which Anthropic announced on December 15, 2026 was moving into Claude on web and desktop. Anthropic said the standalone Claude Science app would be available until December 16, 2026, on Pro, Max, Ultra, and Team plans, and until January 8, 2027, on Enterprise plans. It had shared these dates with app users and admins earlier in December 2026. The coordinator's two groups therefore have different cutoffs: December 16, 2026 for the Team group and January 8, 2027 for the Enterprise group.